**Who Approves This Entry? A Decision Guide Based on the journal-entry-prep Skill**

The `journal-entry-prep` skill, part of the Finance & Accounting plugin in Anthropic's knowledge-work-plugins GitHub repository, offers a typical approval matrix for journal entries. The questions below route an entry through it.

**Is it a top-side or consolidation entry, or an out-of-period adjustment?** Send it to the controller or someone above the controller. The amount does not matter for either category.

**Is it a standard recurring entry?** The accounting manager approves it, whatever its size.

**Is it non-recurring or manual?** Here the amount decides the approver:

- Under $50K, the accounting manager approves.
- From $50K to $250K, the controller approves.
- Over $250K, the CFO or VP Finance approves.

These dollar figures are typical values and are not fixed rules. The skill says that each organization should set its thresholds based on its own materiality and risk tolerance.

Routing settles who signs, and the skill's review checklist covers what that person verifies before signing. One item concerns authority on the preparer's side: the entry amount should be within the preparer's authority level. The reviewer also confirms that auto-reversal is set appropriately, since accruals should reverse, and that the entry does not duplicate one already recorded. Unusual or large amounts need an explanation and a justification.

The skill assists with journal entry workflows but does not provide financial advice. It says that qualified financial professionals should review all entries before posting.